**Summarizing from the Claude Code rewind menu**

The rewind menu in Claude Code does more than roll code and conversation back to an earlier prompt. It can also summarize part of the conversation when that part has gone stale. The menu is available in a local terminal session, where you open it either by running `/rewind` or by pressing `Esc` twice with nothing typed in the prompt.